**Q:** I pasted URLs from my browser into `blocked_domains` for a Claude Managed Agents web tool, then added `*.example.com` for good measure. Got a 400. Is it the capital letters?

**A:** Capitals are fine, because matching is case-insensitive, and a single trailing `/` is ignored as well. The scheme and the wildcard are what fail. Entries in `allowed_domains` and `blocked_domains` must be plain hostnames, so `https://example.com`, `example.com:443` and `*.example.com` are all invalid. Write `example.com`. You lose nothing by dropping the wildcard, since a listed domain already covers its subdomains.

```json
{
  "type": "web_fetch",
  "name": "web_fetch",
  "enabled": true,
  "blocked_domains": ["example.com"]
}
```

That object belongs in the `configs` array of `agent_toolset_20260401`.